A junior lawyer on an in-house team has been told she can ask Claude about an open workplace investigation, but she doesn't know what to type or in what order.

In the Employment Counsel Plugin (employment-legal) from Anthropic's claude-for-legal GitHub repository, the command is `/employment-legal:investigation-query`. It runs the `investigation-query` skill, which answers questions against an investigation log. The skill's argument hint, the short note showing what input it expects, reads "[matter name] [question]". She therefore supplies two things: first the name of the matter, then the question she wants answered about it.

The skill's own examples put the matter name on the command line and the question below it:

```
/employment-legal:investigation-query [matter name]
What did the respondent say about the December team dinner?
```

She replaces `[matter name]` with her matter and writes her own question.